**Q: Agent loop on the Claude API. Explicit cache breakpoints or automatic caching?**

Use both. The robust shape for prompt caching in an agent loop has two parts:

1. One explicit breakpoint (a `cache_control` marker) on the static prefix, the opening part of the request that stays the same, such as a fixed system prompt.
2. Top-level automatic caching for the tail, the conversation that grows with each turn.

The two parts do different jobs. Automatic caching amortizes cost only within a single conversation, which suits the growing tail. The explicit breakpoint covers the case where many independent conversations share the same static prefix, or where the prefix and the tail change at different rates.